**`scripts/screen.js`, the deterministic sweep**

`scripts/screen.js` is the deterministic sweep of the fraud-detection skill in Anthropic's anthropics/healthcare repository. It runs all detectors and makes zero model calls. Its arguments are the claims database, the quarter and the line of business:

```
scripts/screen.js <corpus.duckdb> <quarter> <lob>
```

Each detector is a single deterministic module named `scripts/dNN-*.js`, and all of them share the Finding shape. `scripts/pipeline.js` carries the sequence run → gate → roll up → rank → `referrals.json`, where the gate is the citation check that recomputes cited numbers.